An administrator rolls out a Claude Code mod to a team that works in VS Code. Most people see its panes in the chat panel, but the group running on Amazon Bedrock sees nothing.

Version is the first thing to check. The Claude Code VS Code extension shows what a mod draws in the chat panel from version 2.1.299 onward. Sessions that don't fetch feature flags, Bedrock sessions among them, need 2.1.304 or later, so that group has to update.

The mod's author can also tell when the panel is drawing. In a `ui.render` hook, `e.surface` equals `vscode`:

```javascript
on('ui.render', { component: 'Pane' }, async ($, e, next) => {
  if (e.requestId !== 'status') return next(e)
  const { Text } = $.ui.resolve(e)
  return Text({ children: [e.surface === 'vscode' ? 'In VS Code' : 'Elsewhere'] })
})
```